Where a Claude user lives determines which compliance channel applies. UK users with a concern under UK OSA duties, whether about illegal content safety duties, content reporting obligations, freedom of expression and privacy, or proactive technology used by Anthropic in breach of its Terms of Service, follow "Report a concern." Australians reporting non-compliance with the DIS Standard, or seeking information on the eSafety Commissioner's role and functions, use "Report a Concern: Australian DIS Standard compliance." For the single point of contact under the DSA, EU users consult "Designated point of contact for users in the EU."